A contractor named Tomás is tidying a client's infrastructure code. He wonders whether he could switch off activity recording in the client's Anthropic organization for a week, switch it back on, and collect that week's events afterward.

He could not get those events back. In the Anthropic Terraform provider, the `anthropic_compliance_settings` resource has one required argument, `state`, whose type is Attributes. That argument turns the Compliance API on or off for the organization. Turning it off stops activity recording, and missed events can't be recovered.

The setting that switches the Compliance API off is:

```terraform
state = { disabled = {} }
```

Had Tomás applied it, the week's events would be missing for good, even after he turned the Compliance API on again with `state = { enabled = {} }`. He leaves the value at `enabled` and cleans up other parts of the configuration.